"Pass" and "full pass" are terms from the measured search for latency on a Claude API workload. A pass, also called a run, takes a set of configurations (combinations of model, effort level and thinking setting) and runs them over the same tasks, interleaved. The baseline, meaning the current setup, is always one of them. A full pass is one that covers the whole eval, less any tasks that were set aside.